**`Query.reinitialize()` in the Claude Agent SDK for TypeScript**

`Query.reinitialize()` is a method on `Query` that the Claude Agent SDK for TypeScript added in version 0.3.195. Calling it does two things: it re-sends the initialize control request, and it redelivers permission prompts and dialog prompts that are still pending. It is meant for use after a transport gap, when the connection has been interrupted.